**Will Python workflows survive the code execution upgrade?**

*Our analysts have lots of prompts where Claude crunches data in Python through `code_execution_20250522`. The newer versions talk about Bash and files, so I'm worried Python got dropped. Do we need to redo those workflows?*

No. The current versions of the Claude API's code execution tool, `code_execution_20250825` or later, are backward compatible with the legacy Python-only version. All existing Python code execution keeps working exactly as before, and Python-only workflows need no changes.

The upgrade itself is a change to the tool's `type` string. Separately, look at application code that parses responses: the API replaces the old Python execution blocks with new Bash and file operation response types.